Elena, a freelance bookkeeper, has already encoded a photographed receipt as text and written an instruction asking for its contents. What she lacks is the line that actually sends everything off and brings back an answer.

That line is `client.messages.create` in the Anthropic Python SDK. The Claude Cookbook document transcription examples all call it with three arguments: `model`, set from `MODEL_NAME` (`"claude-opus-5-5"`), `max_tokens` set to 2048, and `messages`, the list holding the image-plus-text user message.

```python
from anthropic import Anthropic

client = Anthropic()
MODEL_NAME = "claude-opus-5-5"

message_list = [{"role": "user", "content": [
    {"type": "image", "source": {"type": "base64", "media_type": "image/jpeg", "data": receipt_base64}},
    {"type": "text", "text": "Transcribe this text. Only output the text and nothing else."},
]}]

response = client.messages.create(model=MODEL_NAME, max_tokens=2048, messages=message_list)
```

`receipt_base64` is her base64-encoded JPEG. The cookbook uses the identical call for typed text, handwriting, forms, document questions and JSON output, changing only the image and prompt in `message_list`.